Searching a team chat for a quick fix, a developer on a gardening-advice bot finds a colleague's tip to set `prefix_mismatch_behavior`. He sets it, yet the Claude API still answers with a 400 `invalid_request_error` saying that `thinking` or `redacted_thinking` blocks in the latest assistant message cannot be modified.

Two different failures are in play, and the message text tells them apart. The prefix check fails with an error saying that a block is bound to a different conversation. The modified-block error arises when thinking blocks in the request don't match what the API returned. Setting `prefix_mismatch_behavior` might not clear the second one.

His error starts with a position such as `messages.1.content.0`, which points to the offending block. He traces where the bot changes or drops that block and resends `thinking` and `redacted_thinking` blocks exactly as received.